# The MCP Inspector web client: architecture and first launch

The MCP Inspector is a tool for connecting to Model Context Protocol (MCP) servers and working with what they expose. Its richest surface is the graphical web client, which has two parts: a single-page app in the browser and a small Node server behind it. The Node server, not the browser, owns the actual MCP connections. The web client is the default mode, so a launch with no mode flag opens it.

```bash
npx @modelcontextprotocol/inspector                       # add servers in the UI
npx @modelcontextprotocol/inspector node build/index.js   # ad-hoc stdio server
npx @modelcontextprotocol/inspector --catalog ./mcp.json  # catalog file
```

The first form leaves the choice of servers to the UI. The second takes a command and uses it as an ad-hoc stdio server. The third reads the server list from a catalog file.

Because the Node server can spawn processes on your machine, it protects every `/api/*` route with a session token that belongs to a single launch. The launcher prints a URL that contains this token. Open the printed URL, and do not type `localhost:6274` from memory.

Most tabs in the interface depend on what the connected server reports, but two are permanent. **Servers** holds the server list, where you add, edit, import and connect servers and open per-server settings. **Protocol** shows the JSON-RPC transcript of requests, responses and notifications. Whatever a server supports, those two tabs let you connect to it and read the messages exchanged.